The setup file for Enterprise Frontier Safeguards (EFS, in beta on Claude Platform) comes from the Claude Console and is run by a cloud admin. It creates the bucket, on Amazon S3 or Google Cloud Storage, creates a key, and gives Anthropic access. The work then passes to an Organization Admin, who connects that bucket in the Claude Console and turns on EFS workspace by workspace.